**Annotated listing: the hello server behind a test MCP tunnel**

A team with research-preview access to MCP tunnels on Claude Platform (requested at claude.com/form/mcp-tunnels) can test a Kubernetes install before any real MCP server exists. Anthropic's Helm chart, `oci://us-docker.pkg.dev/anthropic-public-registry/charts/mcp-tunnel`, brings up the tunnel stack as one Deployment attached to a tunnel, and this small Python program gives it something to reach:

```python
from mcp.server import MCPServer

mcp = MCPServer("hello-server")


@mcp.tool()
def hello(name: str = "world") -> str:
    """Say hello to someone."""
    return f"Hello, {name}!"


if __name__ == "__main__":
    mcp.run(transport="streamable-http", host="0.0.0.0", port=9000, stateless_http=True)
```

- `MCPServer("hello-server")` creates the server object.
- `@mcp.tool()` turns `hello` into a tool, with `name` defaulting to `"world"`.
- `mcp.run(...)` serves the `streamable-http` transport on `0.0.0.0`, port 9000, with `stateless_http=True`.

In the cluster, the file is stored as `hello_server.py` in a ConfigMap called `hello-mcp-src` in the `mcp-tunnel` namespace. A Deployment named `hello-mcp` mounts it at `/app` in a `python:3.13-slim` container and starts it with `pip install --quiet mcp && python /app/hello_server.py`. A Service, also named `hello-mcp`, exposes port 9000.

The last piece is a route, an entry in the chart's `values.yaml` that maps a name to an upstream server's URL:

```yaml
gateway:
  config:
    routes:
      echo: http://hello-mcp:9000
```

Several names are in play, and the route key decides the hostname. Claude reaches this server at `echo.<your-tunnel-domain>`, not at a name built from `hello-server` or `hello-mcp`. The server must be running and reachable from the cluster at the URL on the right-hand side.